"Is the keyword half of our search contributing anything?" asks a data scientist whose documentation bot merges two result lists. The Python hybrid search evaluation in the Claude Cookbook guide "Enhancing RAG with contextual retrieval" (September 13, 2024) shows a way to answer that: it reports what share of the retrieved results came from each method.

The two methods are semantic search over contextual embeddings and BM25 keyword search in Elasticsearch. The function `retrieve_advanced` counts a result found by only one method toward that method, and gives 0.5 to each when both found it. On the guide's 248 codebase queries, where k is the number of results returned, the shares were:

- k=5: semantic 54.6%, BM25 45.4%
- k=10: semantic 57.6%, BM25 42.4%
- k=20: semantic 60.8%, BM25 39.2%

The semantic share rose as k increased. She can apply the same tally to her own merged lists.